Lena, an IT administrator at a hospitality group, needs a full list of the company's Zoom users, and the results come back in several batches. An old script she found steps through them by counting pages: one, two, three. She wonders whether to copy that approach.

She should not. For pagination in the Zoom REST API, the Zoom plugin's `build-zoom-rest-api-app` skill (anthropics/knowledge-work-plugins) gives a direct rule: use `next_page_token`, not `page_number`. Its reason is that `page_number` is legacy and being phased out, while `next_page_token` is the recommended approach.

In practice, Lena writes her new script around `next_page_token` and plans to replace `page_number` in the old one. The skill sends pagination questions to `troubleshooting/common-issues.md`, and its `examples/user-management.md` covers user CRUD (create, read, update, delete), pagination and bulk operations.